**Which Claude Platform API handles federation rules**

*I figured federation issuers would be covered on the Claude Platform Workspaces page, next to member management. I can't spot them there. Wrong place?*

Yes, it is the wrong page. Federation has its own API on Claude Platform, the WIF Admin API, and three kinds of object are managed through it: service accounts, federation issuers and federation rules. Its documentation lives at `https://platform.claude.com/docs/en/manage-claude/wif-admin-api.md`. The Workspaces page you were reading deals with something else, namely creating, listing and archiving workspaces and managing their members. For any task that touches an issuer, a federation rule or a service account, start from the WIF Admin page.